# Questions and answers: renewing your own server certificate on a Claude Enterprise MCP tunnel

**Will the tunnel renew my certificate before it expires?**
It won't if you issued the certificate. On an MCP tunnel in Claude Enterprise that uses your own certificates, no job renews the server certificate, and requests fail once it expires. The case is different when the setup component issues the server certificate. Your task then is to check that renewal runs.

**When should I renew?**
Renew before the expiry date, or whenever the certificate must cover an additional hostname.

**What does a renewal consist of?**
It has four steps. Issue a new `tls.crt` and `tls.key` from your certificate authority (CA) that meet the server certificate requirements. Check the new certificate, and stop if it fails. Write both files to every install. Finally, confirm that the proxy loaded the certificate.

**Does the proxy need a restart?**
No, it loads the new certificate while it runs.

**How can I tell that it worked?**
Read the `mcp-proxy` log on each install. The line `TLS certificate reloaded` appears within 2 minutes of writing the files. Helm has one exception: if the pods are in `Init`, delete them so that they restart, and skip the log check.

**My team deploys with Argo CD. Which steps apply?**
Installs managed with Argo CD or `kubectl apply`, including Kustomize, follow the Helm instructions wherever the tool has none of its own. Unless a step says otherwise, Helm commands use `values.yaml` and the name `mcp-tunnel`, while Docker Compose commands run in the install's deployment directory.

**What if my install has a different name?**
Put that install name in place of `mcp-tunnel` in each step and command for it.